**Certificates from the MCP tunnels setup component**

The setup component, the `setup` binary inside the `mcp-proxy` image, generates compliant certificates automatically for MCP tunnels on Claude Platform (research preview). It produces an ECDSA P-256 certificate authority (CA) with 5-year validity. It also produces an RSA 4096-bit server certificate with a wildcard Subject Alternative Name (SAN) and 90-day validity. The detailed certificate requirements need attention only from teams that issue certificates through their own PKI.